Before a release, Daniel, a QA tester for a language-exchange app, asks the developers for somewhere he can exercise a call much as real users would, and see what happened and when. The app is written in React Native with the Zoom Video SDK.

For a production-like test surface, the event handling example in the partner-built Zoom plugin (part of Anthropic's knowledge-work-plugins repository) recommends a single custom session screen containing:

- join and leave actions
- local controls: mute-unmute and video on-off
- device controls: camera switch and speaker toggle
- remote participant video tiles
- a timestamped event log panel

With that one screen, Daniel can join a session, toggle his microphone and camera, switch devices, watch the other participants, and read the log of events with their times. The example says this minimal UI gives fast validation of core media and event paths.